`permissions.denyInsteadOfPrompting` is a Claude Code setting that changes what happens when a tool call needs the user's approval. Such a call would otherwise wait at a permission prompt until someone answers. With the setting set to `true`, Claude Code denies the call and the turn continues. The effect, according to Anthropic's Claude Code changelog, is that unattended sessions stop less often. The setting is available from Claude Code 2.1.319.